**Q: Isn't auto permission mode TypeScript-only? I remember `"auto"` not being a valid permission mode type in the Python Agent SDK.**

That memory fits an older release. Version 0.1.57 of the Claude Agent SDK for Python added `"auto"` to the `PermissionMode` type, the type that lists the permission modes the SDK accepts. The change brought Python to parity with the TypeScript SDK and with CLI v2.1.90+.

If your type checker rejects `"auto"` as a `PermissionMode` value, check which version of `claude-agent-sdk` is installed, because releases before 0.1.57 did not include it in the type.